**Troubleshooting: you expected the Claude Console for your Google Cloud project**

**Symptom.** Your application calls Claude, your team says it runs "on Google Cloud", and you are unsure whether the Claude Console at `platform.claude.com` is where you manage it.

**Background.** Of the two Claude offerings on Google Cloud, the Claude Console is the management console for Claude Models on Google Cloud (Anthropic managed). In that offering Anthropic runs the Claude API, the rate limits are Anthropic's to manage, and the project has a new Anthropic organization created for it. Claude Models on Google Cloud (Google managed) is managed in the Google Cloud console.

**Check the client name.** Search the code for the Anthropic SDK client. `GoogleCloud` in the name, as in `AnthropicGoogleCloud`, points to Anthropic managed. `Vertex` in the name, as in `AnthropicVertex`, points to Google managed. Make the search case-insensitive if the code is Go, where both words are written entirely in lowercase.

**Check the host.**

| Host in your requests | What it means |
| --- | --- |
| `claude.googleapis.com` | Anthropic managed |
| An Agent Platform host, for example `aiplatform.googleapis.com` | Google managed |
| `api.anthropic.com` with an API key | Neither offering |

**If both checks say Anthropic managed.** Start in the Google Cloud console, where the offering is the option labeled "Anthropic managed", and open the Claude Console from there. The IAM roles that grant access to this offering are `roles/claude.admin`, `roles/claude.user` and `roles/claude.viewer`, so verify which of them your identity holds.

**If they say Google managed.** Stay in the Google Cloud console.